**Swapping the setup token in a Helm cluster**

To swap the setup token for a Helm-deployed Claude Enterprise MCP tunnel, note which credential is stored if it's the wrong one, remove the old Secret, and pipe the pasted token in through standard input:

```bash
kubectl -n mcp-tunnel delete secret tunnel-setup --ignore-not-found
(
  printf 'Setup token: '; read -rs TOKEN; echo
  [ -n "$TOKEN" ] && printf %s "$TOKEN" |
    kubectl -n mcp-tunnel create secret generic tunnel-setup \
      --from-file=setup-token=/dev/stdin
)
```

An empty paste creates nothing. `mcp-tunnel` is the default install name, and a different name replaces it. The line `secret/tunnel-setup created` confirms that the `tunnel-setup` Secret now exists. On a research preview tunnel, use this from release 3.0.0.